**Two accepted patterns in hand-written PHP SDK code**

Narrowing a type for the PHPStan analyzer with `assert()` draws no review finding in the Anthropic SDK for PHP, provided that is its sole purpose and the code already guarantees the value. Declaring a helper class in the same file as its single user is likewise accepted when the class is marked `@internal`; that allowance ends if the helper names a class from an optional package. `REVIEW.md` in the anthropics/anthropic-sdk-php repository grants both exemptions.